An old checkpoint (a signed commitment to an Access Transparency log's contents) needs its original public key to stay available, and a new checkpoint needs its key to be known in advance. Planned key rotations in Anthropic's beta transparency log satisfy both: earlier keys remain on the list, and the incoming key is listed before it signs anything, so saved checkpoints continue to verify. The list is served in-band through the Compliance API by the verifier keys endpoint.